**Python SDK, custom terminators like END and STOP: which parameter, and where does the match show up?**

The Messages API parameter is `stop_sequences`, a list of strings. When Claude encounters one of them, the response has `stop_reason` equal to `"stop_sequence"`, and the matched string is in `response.stop_sequence`.

```python
client = anthropic.Anthropic()
response = client.messages.create(
    model="claude-opus-5-6",
    max_tokens=1024,
    stop_sequences=["END", "STOP"],
    messages=[{"role": "user", "content": "Generate text until you say END"}],
)

if response.stop_reason == "stop_sequence":
    print(f"Stopped at sequence: {response.stop_sequence}")
```

Watch the spelling of the two names: the request parameter is plural and the response field is singular. Check `stop_reason` before reading the field, since a response that ended another way, such as `end_turn`, can carry `"stop_sequence": null`.